Omar started an agent conversation inside one repository. His follow-up script lives in a different folder, so he has been changing directories before every run, assuming the conversation can be found only from its birthplace.

On current versions that step is unnecessary. A Claude Agent SDK session, the conversation history saved to disk, can be resumed by ID from any working directory, because Claude Code searches beyond the current project directory for the ID. Omar passes the ID as usual: `ClaudeAgentOptions(resume=session_id)` in Python or `options: { resume: sessionId }` in TypeScript.

Two conditions apply. The session file must still exist on the current machine. Also, before Claude Code v2.1.223 the lookup was scoped to the current project directory and its git worktrees, and SDK versions that bundle an older CLI still behave that way. If Omar's SDK bundles such a CLI, he still needs to run from the original project or one of its worktrees.